Dividing total ad spend by clicks gives cost per click (CPC), and dividing it by conversions gives cost per acquisition (CPA). Revenue over ad spend is return on ad spend (ROAS), while the price of 1,000 impressions is cost per mille (CPM). Clicks over impressions is click-through rate (CTR), and conversions over clicks is conversion rate. These are the paid advertising formulas Claude has on hand in the performance-report skill of the marketing plugin, in Anthropic's knowledge-work-plugins repository.